Some changes can't be made by a pipeline at all, because the Claude Tag API, a beta for Claude Enterprise organizations only, offers no endpoint for them; disconnecting a Slack workspace is an example. If manual changes of that kind are also being refused, an organization owner has to lift the restriction first. Doing so lifts it entirely, and nothing is refused again until an owner re-enables Claude Tag read-only mode.